Looking for a function that takes a string and posts it in a Zoom meeting, Hiroshi, a contractor building a Windows tool for an auction house, finds that the send call expects a message object instead.

The Zoom plugin's Windows Meeting SDK chat example, in Anthropic's knowledge-work-plugins repository, sends every message with a builder pattern. The app asks the `IMeetingChatController` for an `IChatMsgInfoBuilder` through `GetChatMessageBuilder()`, sets the text, recipient and type with `SetContent`, `SetReceiver` and `SetMessageType`, and calls `Build()` to produce an `IChatMsgInfo*`. That object is what `SendChatMsgTo` accepts. The example checks the controller, the builder and the built message for null before using each one.

```cpp
if (!g_chatController) return;

IChatMsgInfoBuilder* builder = g_chatController->GetChatMessageBuilder();
if (!builder) return;

builder->SetContent(message);
builder->SetReceiver(0);
builder->SetMessageType(SDKChatMessageType_To_All);

IChatMsgInfo* msgInfo = builder->Build();
if (msgInfo) {
    g_chatController->SendChatMsgTo(msgInfo);
}
```